**Finding out whether your customizations cause safety flags in Claude Code**

When a safety classifier keeps flagging Claude Code requests and moving the session to a fallback model, the trigger may be something you added rather than your prompt. CLAUDE.md content, skills, MCP servers, and hooks are all candidates. To test this, launch a session that turns customizations like these off by running `claude --safe-mode`. Keep one limit in mind when reading the result: directory names and git status still go out with the request, so the test doesn't rule those out.